More than 60% of the Fortune 500 trust CrowdStrike's platform, according to an Anthropic article from May 21, 2026. One offering brought to that platform searches customer applications continuously for latent zero-days, confirms what it finds, and speeds up remediation before new code is in production. It combines Claude Opus with proprietary agent frameworks and CrowdStrike's AI Red Team Services, under the name Frontier AI Readiness and Resilience Service.